**Include order for the Zoom Meeting SDK for Windows**

Include order is called critical by the zoom-meeting-sdk-windows skill, part of the partner-built Zoom plugin, for code compiled against the Zoom Meeting SDK for Windows. `<windows.h>` must be first and `<cstdint>` must be second, and the SDK headers follow in a specific order:

```cpp
#include <windows.h>
#include <cstdint>
// SDK headers follow, in a specific order
```

The required order is documented in the skill's Build Errors Guide at `troubleshooting/build-errors.md`.